**One progress update per log line?**

*Async tool call, Claude Messages API. The job prints constantly. Send every line as its own running result?*

Batch them. A progress update, meaning a `tool_result` block with `status: "running"` sent for an earlier call, isn't pushed over an open connection. Every update costs a request and a response from Claude, so per-line updates would mean a round trip for each line. Collect whatever output arrives between requests and send it as a single `tool_result` block for that call, with a line break between the joined outputs. A message should hold only one result for each call anyway.